Ingrid, who watches cloud spend at a document-processing startup, suspects that very long prompts account for much of the company's Claude token use. She also wants to see in which region that work ran.

Two filters on the Claude API's beta endpoint `GET /v1/organizations/analytics/usage` answer this. `context_windows[]` selects context-window pricing tiers, either `0-200k` or `200k-1M`. `inference_geos[]` selects inference regions: `global`, `us`, or `not_available`, which matches rows where the region is unset. The matching breakdowns are `group_by[]=context_window` and `group_by[]=inference_geo`.

```
GET /v1/organizations/analytics/usage?starting_at=2026-03-01T00:00:00Z&context_windows[]=200k-1M&inference_geos[]=us&inference_geos[]=not_available&group_by[]=inference_geo
```

Array filters such as these accept at most 100 items each. Ingrid needs an API key with the `read:analytics` scope or an Admin API key, and organizations with HIPAA readiness enabled receive a 400 error.